A lab operations manager watches staff retype results between lab, clinical and manufacturing systems that do not connect. Before anyone pilots AI, he wants to rate the company's technology honestly.

Anthropic's Enterprise AI Transformation Guide for Life Sciences includes a self-assessment, the Life Sciences AI Adoption Index, with two dimensions for this.

Data infrastructure begins at siloed lab, clinical and manufacturing systems with manual data entry (1–2 points). The middle level is a centralized data warehouse with basic governance and lineage tracking (3–4). The top is a modern platform with automated pipelines from bench to submission (5–6).

Technical capabilities begin at legacy LIMS and ERP with limited cloud adoption (1–2), move to hybrid cloud with basic DevOps and some API integrations (3–4), and reach cloud-native systems with a strong engineering team and real-time data access (5–6).

The retyping places his data infrastructure at 1–2.